A `404` error from the Admin API's project tag endpoints isn't proof that a claude.ai project is gone. These beta endpoints, which eligible Claude Enterprise organizations use to read and set labels that group usage and cost, return `404` for projects protected with trusted devices, deleted projects, other organizations' projects, and projects that claude.ai creates for a feature of its own. Several of those projects do exist. The four cases are also not a complete list, since other projects can return the same error.